# Design note: networking for Claude apps gateway on AWS

In the example AWS layout, which is customer-managed rather than a supported production deployment, Claude Code clients reach Claude apps gateway through an internal Application Load Balancer (ALB), and the gateway runs in private subnets beside Amazon RDS for PostgreSQL.

**Addressing.** The CLI's `/login` runs a private-network check that requires every address of the gateway name to be private. A dual-stack internal ALB publishes public-range AAAA records, so login fails with `Gateway hosts must be on your organization's private network; <host> resolves to the public (or unrecognized) address <ip>`. We create the ALB with `--ip-address-type ipv4`; a separate internal-only DNS name with no public AAAA record also works.

**Idle timeout.** The ALB's default closes a connection after 60 idle seconds. Gateways older than v2.1.229 send nothing while a Bedrock or Claude Platform on AWS upstream is quiet, as during extended thinking, so streams can drop partway. Updating to v2.1.229 or later fixes this, and so does setting `idle_timeout.timeout_seconds` to `3600` with `modify-load-balancer-attributes`. On EKS, both ALB settings are Ingress annotations:

```yaml
alb.ingress.kubernetes.io/ip-address-type: ipv4
alb.ingress.kubernetes.io/load-balancer-attributes: idle_timeout.timeout_seconds=3600
```

**Egress.** An ECS task that can't reach Secrets Manager or ECR stops with `ResourceInitializationError`. The subnets need a NAT gateway or, lacking one, an S3 gateway endpoint plus interface endpoints for Secrets Manager, ECR, and CloudWatch Logs, which the `awslogs` driver requires at that stage.

**Database path.** The service shares a VPC with the DB subnet group, and the database's security group allows port 5432 from the gateway's security group. Missing either condition makes boot exit with a Postgres connection-timeout error.